A chief of staff has to serve three audiences with one piece of competitor research. The chief executive will read a single page, the product team wants everything, and the sales team wants a side-by-side view. The `/competitive-analysis` command in Anthropic's research-agent demo, part of the claude-agent-sdk-demos repository, asks for a report suitable for all three uses. Its Output Format instructions list an executive briefing, described as a "1-page summary"; a detailed analysis, described as "full findings"; and a comparison matrix, set "vs. competitors". The chief of staff can hand the short summary to the executive, give the full findings to the product team, and pass the matrix to sales.